A sailing club's assistant should see the race calendar only after a skipper signs in. Its developer already has a working toolset entry for the calendar's MCP server, with tuned settings, and wonders whether offering it later means learning a new format.

It doesn't. With the Claude API's beta for adding an MCP connector server mid-conversation, the `mcp_toolset` object is the same one that would go in `tools`, `default_config` and `configs` included. It gets wrapped in a `tool_definition`, inside a `tool_addition` block, inside an appended system message:

```json
{
  "role": "system",
  "content": [
    {
      "type": "tool_addition",
      "tool": {
        "type": "tool_definition",
        "definition": { "type": "mcp_toolset", "mcp_server_name": "calendar" }
      }
    }
  ]
}
```

The server's tools are available from that point onward. The request also lists the server in `mcp_servers` and sends `inline-tools-2026-09-15` with exactly one of `mcp-client-2026-09-15` or `mcp-client-2026-11-21`.